A memo sometimes needs the numbers behind one of its options before the writing is finished. Asking Claude from Word for that model opens Excel, where a multi-tab model with inspectable formulas gets built on assumptions taken from the brief Claude had just read in Word. The feature at work is the cross-app conversation in Claude in Microsoft 365, the Claude add-in for the Office apps.